**A refusal caused by capacity on the second model**

An application with fallback enabled sees a refusal from the Claude API that no second model answered. One explanation is that the second model was unavailable: it hit a rate limit or was overloaded, so the fallback attempt couldn't run and the refusal was returned. In those two situations the response carries a model name for the developer to read, and a manual retry is possible when the refusal category permits. The name is found in `stop_details.recommended_model`.